Customer orders can be managed from a dashboard page, and product details edited in a dashboard modal. Form submissions can be handled by a backend API endpoint, user reviews stored in a data collection, a product carousel shown in a site widget, and custom shipping rates calculated by a service plugin. These six pairings of task and component make up the example prompts that the Claude marketplace listing offers for the Wix plugin, to be tried when asking Claude to build features for a Wix CLI app.